**We just wrapped up an engagement, and it happens to be the matter I have active in the employment-legal plugin. What actually happens when I close it?**

You close it with the matter's slug, its short name:

```
/employment-legal:matter-workspace close <slug>
```

The matter-workspace skill in Anthropic's claude-for-legal repository directs Claude to confirm that `matters/<slug>/` exists, then append a "Closed" entry with today's date to the matter's `history.md` log. After that the whole folder moves from `matters/<slug>/` to `matters/_archived/<slug>/`. Since yours is the active matter, one more step applies: the `Active matter:` line in the practice-level CLAUDE.md is set to `none — practice-level context only`. That reset happens only when the closed matter was the active one.